Priya is building a homework helper in Python and has noticed she already has the arithmetic functions she wants Claude to use. She was about to write a separate definition for each one by hand. The Anthropic Python SDK turns any Python function into a tool, meaning a function the model can ask to have called, with the `@beta_tool` decorator. She imports it and places it above a function that has a docstring:

```python
from anthropic import beta_tool

@beta_tool
def sum(left: int, right: int) -> str:
    """Adds two integers together.
    Args:
        left (int): The first integer to add.
        right (int): The second integer to add.
    Returns:
        int: The sum of left and right integers.
    """

    return str(left + right)
```

If Priya later moves the helper to the SDK's async client, two things change: `@beta_async_tool` takes the place of `@beta_tool`, and the function is written with `async def`.